# Design note: keeping tool and parameter names aligned across C#, Go and Java

A team offers the same addition tool to Claude from three codebases, each using its SDK's tool runner (a beta helper that executes tools and manages the conversation). The tool should be called `calculate_sum` everywhere, with parameters `a` and `b`. Each Claude SDK takes those names from a different place.

**C#.** The name is typed twice. A `BetaRunnableTool` has its own `Name`, a `Run` delegate that fires on a tool call, and a `Definition`. That `Definition` is a `BetaTool` holding another `Name` alongside `Description` and `InputSchema`. We set `"calculate_sum"` in both spots. The file imports `Anthropic.Helpers.Beta` and `Anthropic.Models.Beta.Messages`.

**Go.** The name is the first of three arguments to `toolrunner.NewBetaToolFromJSONSchema(name, description, handler)`, found in `github.com/anthropics/anthropic-sdk-go/v2/toolrunner`. That call returns an error next to the tool, which we check. Parameter names follow the `json:` struct tags, so this input type:

```go
type CalculateSumInput struct {
	A int `json:"a" jsonschema:"required,description=First number"`
	B int `json:"b" jsonschema:"required,description=Second number"`
}
```

combined with our name and description yields:

```json
{
  "name": "calculate_sum",
  "description": "Add two numbers together.",
  "input_schema": {
    "type": "object",
    "properties": {
      "a": { "type": "integer", "description": "First number" },
      "b": { "type": "integer", "description": "Second number" }
    },
    "required": ["a", "b"]
  }
}
```

Each `int` field has become an `integer` property, and both appear in `required`.

**Java.** The name comes from the input class of the `BetaRunnableTool`, converted to snake case. We therefore call the class `CalculateSum`, and treat renaming it as renaming the tool. That same class determines the JSON schema and how input is parsed, and the Java SDK marks the tool `strict: true` (strict tool use).